Mei wrote a Claude Code subagent that reads through a large codebase, making dozens of tool calls before it reports back. The token number in its completion log puzzles her, since a job that long ought to have consumed much more.

The number is `total_tokens` on the OpenTelemetry event `claude_code.subagent_completed`, and it is not a sum across the run. It is the token footprint of the subagent's final API request alone: that one request's input, cache creation, cache read, and output tokens. In practice it is roughly the subagent's context size at completion.

Mei can use it to see how large her subagent's context had become by the time it finished. To learn how many tokens subagents used overall, she turns to Claude Code's token counter metric filtered to `query_source` `"subagent"`, a category that also includes requests from agent-based hooks.